**Comparison: what changes when `cma-sandboxes` runs on GKE instead of Amazon EKS**

Anthropic's `cma-sandboxes` Helm chart gives every Claude Managed Agents (beta) session a pod of its own. Both services share the basics: gVisor nodes, a network plugin that enforces NetworkPolicy, and a namespace with Restricted Pod Security Standard labels, a Secret holding the environment ID and environment key, and the dispatcher's TLS certificate.

| Topic | Amazon EKS | GKE |
|---|---|---|
| Agent Sandbox | Controller | Add-on |
| Warm pool (pods ready for new sessions) | Two by default (`sandbox.warmPoolSize`) | None |

GKE adds two requirements of its own.

**Versions.** The cluster must run GKE 1.35, or 1.36.3-gke.1767000 or a later 1.36 version. An automatic upgrade to the next minor version can break sandboxes, so a maintenance exclusion has to block such upgrades. It expires no later than the end of support for the minor version, and upgrading before that point is your job.

**DNS.** A top-level `gke` value has to match the cluster:

| DNS setup | Value |
|---|---|
| Cloud DNS (used by Autopilot), with or without NodeLocal DNSCache | `gke: {dns: cloudDns}` |
| kube-dns with NodeLocal DNSCache (default on new Standard clusters) | `gke: {dns: nodeLocalCache, kubeDnsUpstreamIP: <address>}` |
| kube-dns, no cache | None needed |

For a Standard cluster, read the **DNS provider** field on its Google Cloud console page. On kube-dns, `node-local-dns` pods in the output of `kubectl -n kube-system get pods` mean that the cache is on. This command prints the address:

```bash
kubectl -n kube-system get svc kube-dns-upstream -o jsonpath='{.spec.clusterIP}'
```

A new default Standard cluster installs cleanly without the value, but its sandboxes then can't resolve hostnames.